A platform engineer at a logistics company already has temporary AWS credentials in his shell. He wants to see what saved agent memory exists on Amazon Bedrock, but he isn't sure which host to call or how to prove who he is.

He needs the beta List Memory Stores (Amazon Bedrock) endpoint of the Claude API, which lists memory stores, the Managed Agents resources that attach to sessions. Its address is `https://bedrock.$AWS_REGION.amazonaws.com/anthropic/v1/memory_stores`, with his AWS region in the host name. Anthropic's example request authenticates with AWS SigV4 request signing, scoped as `aws:amz:$AWS_REGION:bedrock`. It uses the access key ID and secret access key, plus an `x-amz-security-token` header that carries the session token:

```bash
curl https://bedrock.$AWS_REGION.amazonaws.com/anthropic/v1/memory_stores \
    -H 'anthropic-version: 2026-10-21' \
    -H 'anthropic-beta: managed-agents-2026-04-01' \
    --aws-sigv4 "aws:amz:$AWS_REGION:bedrock" \
    --user "$AWS_ACCESS_KEY_ID:$AWS_SECRET_ACCESS_KEY" \
    -H "x-amz-security-token: $AWS_SESSION_TOKEN"
```